**The Compliance Access Key I was given has `read:org_audit` and nothing else. Must I go back and ask for `read:compliance_activities` too before reading Security posture activities?**

No, either scope is enough. Reading Security posture activities from the Compliance API Activity Feed into a SIEM (security information and event management) system takes a Compliance Access Key holding `read:compliance_activities` or `read:org_audit`. The other condition is coverage: the key has to cover the organization whose activities you want, and the Compliance API has to be enabled. Send the key in the `x-api-key` header, next to the version header:

```bash
curl --fail-with-body -sS -G \
  "https://api.anthropic.com/v1/compliance/activities" \
  -H "x-api-key: $ANTHROPIC_COMPLIANCE_ACCESS_KEY" \
  -H "anthropic-version: 2026-10-21" \
  --data-urlencode "activity_types[]=org_security_control_attestation_updated"
```